**Our app sends a bunch of different account emails and honestly I've lost track of whether they all work. Can Proxy Mail QA go through every one of them?**

That job belongs to `account-email-audit`, a skill in the Proxy Mail QA plugin from the Claude marketplace. It audits every account email an app sends: the sign-up verification and its resend, the password reset, the sign-in code or magic link, the invite, and the email-change message. The skill does this by triggering each of those emails in the app itself, using Proxy Mail QA.